**Incident review: a Ruby import job that kept going after a failed lookup**

*Background.* A nightly job uses the beta tool runner in Anthropic's Ruby SDK, which runs the tools Claude calls and feeds the results back. One night a lookup tool raised an exception. The runner did what it does by default: it passed the error to Claude as a tool result with `is_error: true`, and the loop continued. The team wanted the job to halt.

*Finding.* The Ruby runner has no hook that returns tool results, and the job never looked for them elsewhere. They are reachable, though. By the time `runner.next_message` returns, the turn's tools have run and their results are the last entry in `runner.params[:messages]`. The next request has not yet sent them.

*Fix.* The job now steps the runner itself:

```ruby
loop do
  message = runner.next_message
  break unless message

  last = runner.params[:messages].last
  if last && last[:role] == :user && last[:content].is_a?(Array)
    last[:content].each do |block|
      if block[:type] == :tool_result && block[:is_error]
        raise "Tool failed: #{block[:content]}"
      end
    end
  end

  break if message.stop_reason != :tool_use
end
```

The role and Array checks confirm that the last entry has the shape of a tool-result message before its blocks are examined. There are two normal exits: no message came back, or the stop reason is something other than `:tool_use`.

*Alternative considered.* The `raise` could be replaced by a log line, which leaves the loop running and lets Claude deal with the error. The team chose to stop, because a partial import is worse for them than none.

*Follow-up.* A proposed rewrite in Rust cannot reuse this structure. The Rust SDK offers no tool runner, so error handling there belongs in the manual tool-use loop.